In Anthropic's Founder's Playbook, the fundamental challenge of delegation at a startup's Scale stage concerns institutional knowledge. The founder first has to identify what lives only in their own head or in undocumented workflows. That knowledge then has to be codified into systems with three properties: they are documented, auditable and transferable. The guide raises this while discussing how operational systems should run reliably and sustainably without being babysat.